# Questions from organization administrators about the Anthropic Ruby SDK

**Can Claude Tag be managed from Ruby?**
For Claude Enterprise organizations, yes. The Anthropic Ruby SDK added Claude Tag endpoints in 2.3.0 (2026-10-23). On 2026-11-10, version 2.8.0 added `reply_mode` to Claude Tag's Slack channel settings and reported Claude Tag metrics in the analytics summaries and users reports.

**Which call sets the instructions of a Claude Tag Bundle?**
Update Bundle does. It was added in 2.9.0 (2026-11-16), which also began returning instructions on a Bundle.

**Is there a way to sign organization members out everywhere?**
Support for that shipped in 2.6.0 (2026-11-05).

**When did telemetry and rate-limit administration arrive?**
The Admin API gained telemetry destinations and a destination test endpoint in 1.79.0 (2026-10-14), then workspace rate-limit updates in 1.81.0 (2026-10-20).

**How can a workspace listing be adjusted?**
List workspaces takes `include_default`, added in 1.77.0 (2026-10-07), and an `ids` filter, added in 2.5.0 (2026-11-04).

**Are the analytics, spend limit and RBAC methods generally available?**
GA methods for all three were added in 2.4.0 (2026-11-02), along with `user_profile_id` on External Keys and on Workspaces. For role-based access control (RBAC) roles, read `display_name`, because 1.77.0 added it and deprecated `name`.

**What changed for billing and external keys?**
Version 2.10.0 (2026-11-17) added webhook events for the failure and the recovery of an external key. It introduced the `billing_policy` request parameter as a beta. New error codes were `contract_spend_limit_reached` on messages, `user_profile_billing_not_authorized`, and a set for linked billing refusals.